**How an agent's settings and system prompt are stored together**

Four required settings, one optional setting and a system prompt make up the definition of a Claude Code plugin agent, and all of them sit in one document. The plugin-dev agent-development skill puts the settings in YAML frontmatter at the top: `name`, `description`, `model` and `color` must appear, and `tools` may be left out. The system prompt needs no field of its own, because the text after the frontmatter serves as the prompt. The format that holds both parts is a Markdown file with YAML frontmatter.